**Design note: sequencing the first launch of a Linked billing app**

*Context.* Our app uses Linked billing, in the Claude Platform OAuth beta, so that customers' linked organizations pay for the requests we bill to them. It is in the **Testing** status in the Claude Console, where only the test users we name can link. We don't have invoiced billing, so Anthropic will review the app.

*Domain proof goes first.* Publishing may require a DNS TXT record showing that we control the app's domain, and DNS updates can take as long as 48 hours to take effect. We'll use the **Prove your domain** step in the app page's checklist to set the homepage and collect the record well ahead of launch. Saving edits won't reveal domain problems at this stage, because the Console checks an app in testing for proven domains only when we publish.

*Edits freeze at submission.* While the app is **Testing**, **In review** or **Not approved**, **Save changes** stores name, homepage and redirect URI edits without a confirmation dialog, and a logo saves on upload or removal. The status gives no signal either, as it doesn't change. During a review, such an edit replaces the version Anthropic is reviewing, so we'll agree on any edit as a team before saving it.

*Testing carries on.* Submission sets the status to **In review**. Our test users keep their connections through the review and after a **Not approved** result, and we can still add and remove them.

*One person watches for the result.* Anthropic usually emails the outcome to the person who published the app. The app's page also displays it when the review ends, so we'll check there too.